**What does the response look like when I list a session's resources, and how is it sorted?**

*I'm writing a parser for this and would like to know the top-level shape before I start. I also need to know whether the order means anything.*

List Session Resources, the beta Claude API endpoint at `GET /v1/sessions/{session_id}/resources`, returns an object with two fields.

The first is `data`, an array of `BetaManagedAgentsSessionResource` objects, which are the resources of the Managed Agents session. The order is defined: items are sorted by their `created_at` value.

The second is `next_page`, which is optional and holds either a string or null. A string is an opaque cursor for the next page, and null means that no more results exist. Your parser should therefore accept a string, a null or a missing field there.